Claude Fable 5.2 has no fixed habit of delegating to subagents, the helper agents that receive parts of a task. How much it hands off depends on the harness, meaning the application that runs the model, and on the tasks themselves. In an agentic coding product whose prompts invite delegation, Claude Fable 5.2 delegates readily. That has a cost consequence, because subagents can make up a large part of what a session costs.